**Code review: a script that mirrors Claude Tag workspaces**

The script under review copies workspaces from the Claude API's beta List Slack Workspaces endpoint and treats every newer `updated_at` as a settings change.

```bash
curl -s https://api.anthropic.com/v1/organizations/claude_tag/slack_workspaces \
    -H 'anthropic-version: 2026-10-21' \
    -H 'anthropic-beta: experimental-claude-tag-2026-10-21' \
    -H "Authorization: Bearer $ANTHROPIC_API_KEY" \
  | jq -r '.data[] | "\(.id) \(.updated_at)"' > workspaces.txt
```

**Pagination is missing.** This fetches one page, which is 20 items by default. The response carries a top-level `next_page` beside `data`. Add `limit=100`, the maximum, and loop with `page` set to that cursor until it is null. Keep `include_inherited` identical on every request, since a cursor resumes only a request with the same value.

**Too little is saved.** Each `BetaClaudeTagSlackWorkspace` in `data` has `type: "slack_workspace"`, `id`, `created_at`, `updated_at`, `settings`, `slack` and `sources`. The script needs `settings` for comparison and `slack` for identity.

**The timestamp is over-read.** `updated_at` advances on every change to a setting, but it can also advance when something changes that no response holds. Treat a later value as a prompt to read the workspace again and compare `settings`. It will not reveal Bundle changes either, because attaching or detaching a Bundle does not by itself move it.

**The key is not permanent.** An `id` (prefix `slws_`) and its `created_at`, the setup time by whichever route, hold steady only while the workspace remains set up. After removal and a new setup, the `id` differs and the old one keeps returning 404. Store `slack.workspace_id` too, so that the new `id` can be looked up by the Slack identifier.